**A `count` expression that plans a destroy after an upgrade**

A resource carrying `count = model.effort == "high" ? 1 : 0` can end up scheduled for destruction without any error being raised. The cause is that `model.effort` became an object, so comparing it to a string always gives the same answer: equality with `"high"` yields `false`, and inequality with `"low"` yields `true`. Neither `validate` nor `plan` flags it, so the first plan needs careful reading before `apply`. This hazard comes with upgrading the Anthropic Terraform provider to 0.2.0.